**Worked example: screening a model shortlist for the advisor tool on Google Cloud**

Suppose a developer building a multistep research pipeline on Claude Models on Google Cloud (Anthropic managed) wants to use the advisor tool, in which a lower-cost executor model asks a more capable advisor model for a plan or course correction. The shortlist holds five models: Claude Mythos Preview, Claude Mythos 5.1, Claude Fable 5.2, Claude Sonnet 4.6 and Claude Haiku 4.5.

*Step 1: settle the API.* This platform offers the advisor tool as a beta through the Messages API. No Managed Agents entry exists for it, so there is one model list to check.

*Step 2: lay out the supported models by family.*

| Family | Versions listed for the advisor tool (Messages API, beta, Google Cloud) |
| --- | --- |
| Claude Fable | 5.2, 5.1, 5 |
| Claude Mythos | 5.2, 5.1, 5 |
| Claude Opus | 5.6, 5.5, 5, 4.8, 4.7, 4.6 |
| Claude Sonnet | 5.6, 5.5, 5, 4.6 |
| Claude Haiku | 5.5, 4.5 |

That makes 18 models.

*Step 3: compare each candidate with the table.*

- Claude Mythos 5.1: listed.
- Claude Fable 5.2: listed.
- Claude Sonnet 4.6: listed.
- Claude Haiku 4.5: listed.
- Claude Mythos Preview: not listed. The Mythos row contains only the numbered versions 5.2, 5.1 and 5.

*Result.* Four candidates remain, and Claude Mythos Preview is dropped. The table establishes platform support for the advisor tool only. It doesn't say which model can advise which executor, so that pairing needs a separate check before the developer picks roles.